A `session_rate_limited_error` run means that a Claude Managed Agents (beta) scheduled deployment tried to create a session and got a rate-limit response. The deployment run, the record kept for each trigger attempt, is written immediately, and that attempt is not retried. Another try comes only at the next occurrence on the cron schedule. The error concerns session creation alone: when the underlying API calls made inside a session are rate-limited, the session handles it.